**Q: My Agent SDK agent pulls contact details out of documents, but some documents have no email address. How do I write the schema so those don't break structured output?**

Make the field optional. With Claude Agent SDK structured outputs, the schema should match the task: whenever the task might not supply a piece of information, don't require it. In JSON Schema, you do that by declaring the property and leaving it out of the `required` array. This TypeScript schema defines both `name` and `email` but demands only `name`:

```typescript
const contactSchema = {
  type: "object",
  properties: {
    name: { type: "string" },
    email: { type: "string" }
  },
  required: ["name"]
};
```

Pass it as `outputFormat: { type: "json_schema", schema: contactSchema }` in the `query()` options. Output without an `email` value still matches this schema.